Newfront is a modern insurance platform located in North America and the subject of an Anthropic customer case study. According to that case study, Newfront serves 20% of US startups with unicorn status. The company uses Claude, Anthropic's AI model, through the Claude Platform for two broad purposes: automating tedious insurance tasks and providing instant support.